**Picture this: my agent kicks off a long test run, and halfway through I remember that I forgot to mention a requirement. Can I get an answer from it before the tests finish? This is on Claude Managed Agents.**

You can with async tools. In Claude Managed Agents, async tools let the agent do two things while its tool calls are still running: keep working, and respond to your messages. In your case, the test run continues as a tool call in progress, you send the forgotten requirement, and the agent can reply without waiting for the test results. It can also spend that time on other parts of the task.